A student teacher who leveled reading lessons last term is now placed in a math classroom. Before, she kept the goal the same and changed how students reached it. She asks why Claude's math plans are built around naming something from an earlier grade.

The math reference of Anthropic's `k12-lesson-differentiation` skill explains that prerequisites are non-negotiable in math because math learning is compounding. In its words, "a student without the prior-grade concept cannot make sense of the current one through scaffolding alone." It holds that the prerequisite gap, not the current-grade concept, is typically the actual obstacle. The reference contrasts this with ELA (English language arts) or science, where "same objective, different access" is often sufficient. Her earlier approach suited reading, but for math the skill has Claude identify the missing prior concept and build below-level scaffolds from it.